`/legal-clinic:status` and `/legal-clinic:deadlines` are two case commands in the legal-clinic plugin of Claude for Legal, Anthropic's collection of legal plugins for Claude Cowork and Claude Code. The status command reports case status by audience, and its three audience options are client, professor and court-ready. The deadlines command tracks case deadlines and attaches malpractice-aware warnings. Output from either command is a draft for attorney review.